# Design note: what administrators control in a Claude apps gateway fleet

The Claude apps gateway is a self-hosted service between developers' Claude Code clients and the model provider. This note records where administrator control holds. The first three points apply to Claude Code sessions signed in to the gateway through `/login`.

**Models.** Each policy carries an `availableModels` allowlist. The `/model` picker shows only what that list contains, and a request for a model outside the policy's grant comes back as a 400. The limit also reaches the model a session starts on before the developer has chosen one, so the starting model has to be one the policy allows.

**Policy timing.** At startup the CLI applies the gateway policy at the managed settings tier. Edits made afterward reach running sessions on an hourly poll, except for the changes that apply only at the next launch.

**Telemetry.** A developer's local `OTEL_EXPORTER_OTLP_ENDPOINT` does not decide where data goes. The CLI sends OTLP/HTTP (OpenTelemetry Protocol) exports to the gateway unless a policy names our collector as the endpoint. From there the gateway relays them to the `telemetry.forward_to` destinations. A signal with no destination configured is accepted and then discarded.

**Hooks under embedding applications.** An Agent SDK application may pass `disableAllHooks: true` in its `managedSettings` option, which needs Claude Code v2.1.309 or later, or TypeScript Agent SDK v0.3.309 or later. Where administrators deploy managed settings, Claude Code can ignore that option unless they let an embedding host add policy. When the key applies, it halts user, project and local hooks, along with those in agent frontmatter or the SDK `settings` option. Administrator hooks from managed settings and the application's SDK hook callbacks keep running, so no application can disable our hooks.